**Can I just message the session again after async tools get refused?**

*My Claude Managed Agents session was created fine with async tools, but later the stream showed `model_request_failed_error`, and it turns out async tools were refused. I figured I'd nudge it with another message and carry on.*

For this cause, the fix is a new session. While a Managed Agents (beta) session runs, the Messages API can refuse async tools either for the thread's model or for your organization. Interrupt the agent first, so that its open scripts end. Then create a session without async tools. If the model was the cause, you can instead create one with a model that supports async tools. Other failed model requests share this error type, so confirm the cause first.